**`-refresh=false` and the Anthropic Terraform provider 0.2.0 upgrade**

The `-refresh=false` flag should be left off the first `apply` after upgrading the Anthropic Terraform provider from 0.1.0 to 0.2.0. State from 0.1.0 doesn't hold the attributes that are new in 0.2.0, and with the flag that apply can end with "Provider produced inconsistent result after apply". If it does, the change still goes through, and the next plan is clean.